The error `repository_not_available` comes back from the Claude Tag API with status `400` when an added repository entry names nothing that Claude's GitHub App reaches in a GitHub organization connected in claude.ai. The offending entries are listed in `error.details.repositories`. Check each of them against two things: the connection in claude.ai and the App's installation. The API is in beta for Claude Enterprise organizations only.